`system.message` is an event that your application sends to a Claude Managed Agents session (beta) to append system-level context. It sits alongside the `user.*` family, which includes `user.message`; those events start a session and steer it as it progresses. Both belong to the outgoing half of a two-directional flow, in which you send events to the agent and the session sends its own events back to you.